`agent: agent.id` and `agent: { type: "agent", id: agent.id, version: agent.version }` are two ways for a TypeScript `sessions.create` call in Claude Managed Agents to reference an agent. The first passes the ID alone, while the second is an object that also states the version. Both point to an agent that already exists, which is why `agents.create()` is the required first step.

```typescript
const session = await client.beta.sessions.create({
  agent: agent.id,
  environment_id: environment.id,
  async_tools: { type: "enabled" },
});
```